# How to Add a Custom Connector to a Claude Team or Enterprise Organization

A custom connector links Claude to a remote Model Context Protocol (MCP) server. Anyone can build and host one, but adding it to an organization is restricted. On Team plans, only Owners and Primary Owners can do so. On Enterprise plans, people with a custom role that includes Manage access to Libraries can also add one.

An Owner or Primary Owner follows these steps before members can use the connector:

1. Open **Organization settings > Connectors** and click "Add."
2. Hover over "Custom" and select "Web." Some organizations also see "Auto-connect," which lets members connect without signing in themselves. You set that option up after the connector has been added.
3. Enter the server URL exactly as the provider documents it, path included, such as `https://example.com/mcp`. Click "Continue."
4. Review the name that Claude filled in, because users see this name in the connectors list.
5. Look at the Sign-in method that Claude detected. If the server needs something different, switch to "OAuth," "API key," or "No sign-in."
6. With "OAuth," pick how Claude identifies itself to the server: "Claude's OAuth client (CIMD)," "Automatic registration (DCR)," or "Your own OAuth client."
7. Still with "OAuth," you can let tools that need no account work right away. Open the three-dot menu under Other options and turn on "Sign in when needed."
8. Click "Add."